Someone who wants to reach the Signals electronic notebook through natural language can connect a Claude.AI assistant to the Revvity Signals scientific intelligence platform. The Claude marketplace carries a listing for this purpose, and its name is Revvity Signals AI. That listing offers an "Add to Claude" link for setting up the connection.